**I sent two project tags in one request and the API refused one. I figured the valid one still got saved, but I can't see it.**

It wasn't saved. With the Admin API for Claude Enterprise project tags (beta), an update succeeds whole or not at all: refusing a single tag leaves every tag on the claude.ai project as it was. Take this Python SDK call:

```python
import anthropic

client = anthropic.Anthropic()

client.beta.organization.apps.projects.tags.update(
    "claude_proj_01KGp4eZNug9ri4kE35RSppq",
    tags={"cost_code": "CC-2075", "team": "people"},
)
```

If the API turns down the `cost_code` tag, `team` doesn't become `people` either. Correct the refused tag and send both again. No half-applied state exists to clean up first.